A freelance web developer is finishing an invoicing site written in JavaScript. For the credits page she needs the release terms of the two packages her code uses to handle PDF documents.

Both appear in the license list of skills/pdf/REFERENCE.md, the advanced reference of the PDF skill in Anthropic's anthropics/skills repository. According to that list, pdf-lib is under the MIT License and pdfjs-dist is under the Apache License. The two names start alike but carry different terms, so each needs its own credit line.

The same reference describes pdf-lib as a JavaScript library for creating and modifying PDF documents in any JavaScript environment, and it also shows the MIT License in that library's heading. The developer writes MIT beside pdf-lib, which draws her invoices, and Apache beside pdfjs-dist.